**Decision guide: does "Ship Code Faster with Claude Code on Vertex AI" match your question?**

This on-demand technical webinar on Anthropic's claude.com site deals with Claude Code on Vertex AI from Google Cloud. A developer can compare a current question with its stated learning goals to decide whether to watch.

- **You are planning an architecture and need to know about features.** The webinar aims to clarify feature availability between Claude Code and Vertex AI, so that architecture decisions can be made without ambiguity.
- **You want to know where Claude Code fits in your work.** The session explains Claude Code's core capabilities and how they map to real development workflows.
- **You want to see complete tasks.** Live demonstrations follow Claude Code through real coding tasks end to end, as part of a walkthrough of its capabilities and its Vertex AI setup.
- **You are building on Google Cloud and want guidance.** Applying best practices for building with Claude Code on Google Cloud is among the listed goals.
- **You suspect that other developers have asked the same thing.** Some of the top developer community questions about building with Claude on Vertex AI are answered in the session.

Both companies are represented among the featured speakers. Ivan Nardini is a Developer Relations Engineer (AI/ML) at Google Cloud, and Roy Arsan is listed under Applied AI at Anthropic.